A Claude Code settings download shown on the **Desktop usage** page proves one thing: Claude Code outside Claude Desktop received the organization's settings. It doesn't show that the settings apply on the member's computer, and it doesn't show that a hook ran. Administrators of a Claude Desktop third-party (Desktop 3P) deployment need to check their settings and hooks separately.